The session's `budget` setting offers two exits from a `budget_reached` pause in Claude Managed Agents. One is to change it to a value above the consumed list cost, the amount the session has tracked so far. The other is to remove it:

```json
{ "budget": null }
```

Both are updates to the session's budget, not events posted to `POST /v1/sessions/{id}/events`. No event, whatever its type, resumes a session that is paused at its cap.